**I write Java and my team wants to use Claude Platform on AWS. A colleague told me Anthropic's Java SDK has no client for that. Still true?**

Your colleague's information is out of date. On 2026-05-11, version 0.3.0 of anthropic-java-aws added an AWS client for Claude Platform on AWS. The anthropic-java-aws module is part of the Anthropic Java SDK, in the anthropics/anthropic-sdk-java repository. Version 0.3.0 is the module release that introduced the client, so if your project is on the earlier 0.2.0 release from 2026-04-09, it predates that addition. Note that 0.3.0 here is the number from the anthropic-java-aws module's own changelog, so look for it on that module.